**Q: Do the notes a Claude agent writes between tool calls always come back as ordinary text? I want to suppress them to save time.**

That depends on the model. Some Claude models write progress updates, and on those models the notes between tool calls are returned as thinking blocks. The Thinking documentation for the Claude API lists which models behave this way, so look yours up there. Read the migration notes for that target model before you add an instruction to drop commentary. The instruction suits only cases where nobody reads the text, and it can lower quality because commentary can help keep the model on track on long tasks. Test it on your eval of scored tasks.